A developer building a museum kiosk wants the assistant's replies tidied before visitors read them. Some text should be reworded to fit the small screen, and some housekeeping messages should not appear at all. So far she has patched this with string filters scattered through her display code.

The `MessageDisplay` hook event in the Claude Agent SDK for TypeScript fits this job. A hook is custom logic that runs at a named event. Version 0.3.152 added `MessageDisplay`, which lets hooks transform or hide assistant message text as it is displayed.

She upgrades to 0.3.152 or later and gathers her filters into one hook on the `MessageDisplay` event. That hook transforms the text she wants reworded and hides the text that visitors should not see.